**Which Job holds the schema-change log?**

To read about the database schema change in a Kubernetes install of self-hosted Claude Managed Agents, you need the name of the Job that runs it, and that name is built from the server's Deployment. This query returns the Deployment name:

```bash
kubectl -n cma-server get deployment -l anthropic.com/role=server -o jsonpath='{.items[*].metadata.name}'
```

No output is a cue to check which cluster `kubectl` points to. Append `-migrate` to the returned name and you have the migration Job, written `$server-migrate` when the name is stored in a shell variable called `server`.